**Two summaries from a single API call?**

*Q: I sent one request to the Claude Messages API with web search on and a fairly low compaction trigger. It looks like the conversation was summarized more than once. Bug?*

That is expected behavior. When a request uses server tools such as web search, it can run through several sampling iterations, and threshold compaction (beta `compact-2026-01-12`) checks its trigger at the start of each iteration rather than once per request. If the context reaches the trigger again later in the same request, another compaction can follow. How often this happens depends on your trigger threshold and on how much output is generated. When you account for cost on such requests, sum all entries in `usage.iterations`.